`approval_state` is carried by the supplier-caused flag in the `supplier-escape-to-alternate-source` chain of Anthropic's Claude for Manufacturing plugin. The flag marks the determination that a vendor caused a defect. The downstream skill `supplier-quote-request` is told to check the approval gate rather than assume that the flag's existence implies approval. Where the flag is unapproved, it is reported as a finding that needs an owner and is not acted on.